A sales-coaching product lets an account manager move a summarized conversation from `claude-sonnet-5-5` to `claude-opus-5-5` and load a different persona prompt. The engineer expects the saved summary to be refused and starts writing code to regenerate it.

That code isn't needed. A compaction block from the Claude API (beta, `compact-2026-09-04`) is still accepted when a later request uses a different `system`, different `tools`, or another model that supports on-demand compaction. The same holds when any condition for preserved thinking is broken: the block itself goes through.

The part at risk is the thinking in kept turns, the turns following the block. A model with preserved thinking checks that thinking against the conversation that produced it, and a switch can invalidate it. When a condition is broken, the kept thinking fails on the first later request that sends it, so that is where handling belongs.